Confirming when a temporary upload will lapse takes one line after the upload call. A PHP script using Anthropic SDK 0.43.0 or later, without a beta header, uploads in-memory text to the Claude Files API with a one-day lifetime of 86,400 seconds, fixed from that point on and no guarantee of deletion. It then formats the returned timestamp with `DATE_ATOM`. Since files lacking an expiry report `null`, the script reads the `expiresAt` property through PHP's nullsafe `?->` operator.

```php
use Anthropic\Core\FileParam;

$temporary = $client->files->upload(
    file: FileParam::fromString($content, 'report.txt', contentType: 'text/plain'),
    expiresInSeconds: 86400,
);
$when = $temporary->expiresAt?->format(DATE_ATOM);
echo $when, "\n";
```